The configuration file plainly says protection is off, yet the plan keeps failing. A developer at a camera-rental marketplace stares at the commit, which both disables the safeguard and moves Claude off a retired Slack channel.

With Claude Tag's Terraform provider, one apply can't both turn off `deletion_protection` and remove the channel. The provider takes the argument's value from Terraform state rather than from the configuration, and state still holds `true` until an apply changes it.

So the developer first applies only this edit to the `anthropic_beta_claude_tag_slack_channel` block, adding `enabled = false` if Claude is on in the channel:

```hcl
deletion_protection = false
```

A later apply performs the removal, which takes the channel's sessions and memory with it and can't be reversed. The Claude Tag API is in beta and restricted to Claude Enterprise organizations.